A freelance consultant, Marguerite, wants Claude Code to write a time-tracking note whenever she closes a session. Her add-on needs about four seconds to assemble the note, and the file often never appears.

The add-on is a mod, a plugin with event hooks, and the note is written in a `session.end` hook. All `session.end` hooks share one allowance, which lasts as long as the SessionEnd hook budget. That budget is 1.5 seconds unless you change it. The clock starts when the `SessionEnd` hooks in your settings finish. Claude Code skips a hook that exceeds a time limit.

Because the allowance is shared, every other `session.end` hook draws on the same 1.5 seconds. Marguerite can either change the SessionEnd hook budget to a longer time or shorten the work so that all of these hooks fit together.